**Fetching Managed Agents sessions from a shell**

To retrieve Managed Agents (beta) sessions from a terminal with no filters applied, point curl at `https://api.anthropic.com/v1/sessions` and add a version header, a beta header and your API key:

```bash
curl https://api.anthropic.com/v1/sessions \
    -H 'anthropic-version: 2026-10-21' \
    -H 'anthropic-beta: managed-agents-2026-04-01' \
    -H "Authorization: Bearer $ANTHROPIC_API_KEY"
```

The command has no request body and no query string. It is the simplest form of the Claude API's List Sessions call, and a successful request gets a 200 response with the sessions in JSON.